**Tired of ferrying information by hand**

A talent coordinator at a hotel group spends part of each day copying details out of the systems her team uses and pasting them into Claude Cowork. She would like Cowork to reach those systems itself, while she still decides what it can touch.

Connectors are the feature for this. A connector lets Claude Cowork work directly with a user's systems, and Cowork is more powerful when it does so. To set one up, she navigates to **Customize → Connectors** in Cowork. Permissions and access remain under her control. Connectors sit alongside the working folder, the folder on her machine that Cowork reads from and writes to, where files such as a competency rubric or an interview plan can still be kept.